Sofia keeps an inventory of her company's integrations. For each Anthropic organization webhook she wants its identifier, the time it was set up and the time it was last edited, in a format her spreadsheet scripts can parse.

The `anthropic_beta_organization_webhook` resource in the Anthropic Terraform provider reports all three as read-only attributes. `id` is the webhook endpoint's ID. `created_at` records when the endpoint was created, and `updated_at` records its most recent change. Both timestamps use RFC 3339 format. Along with `state` and `disabled_reason`, these make up the resource's full set of read-only attributes. The `id` is also the value Sofia's team supplies when regenerating the endpoint's signing secret through the API.